An associate at a firm whose main client avoids disputes unless a lawsuit is truly likely asks whether declaring that cautious stance during setup changes anything, or whether it is just a label in a file.

In the ip-legal plugin (repository anthropics/claude-for-legal), the stance is called the enforcement posture, and the cold-start interview asks the user to choose Aggressive, Measured or Conservative. The interview says this choice feeds two skills, /infringe and /cd, which handle infringement triage and cease-and-desist letters. In its words, "every triage and draft gets run through your posture before the skill concludes." For the associate, picking Conservative, which means asserting only when filing is probable and the business has signed off on the fight, sets the stance that each triage and each draft letter is run through before the skill finishes.